A command-line journaling companion written in Go prints a recap of what the writer typed, skipping Claude's replies. It tells the two apart by comparing each message's speaker with a constant, which the upgraded SDK no longer defines.

The Claude Go SDK v2, for API version `2026-10-21`, removed the `MessageParamRole` and `BetaMessageParamRole` types along with their constants. `MessageParam` is now a union with three pointer fields: `OfUser` (`*UserMessageParam`), `OfAssistant` (`*AssistantMessageParam`), and `OfSystem` (`*SystemMessageParam`). The field that is set identifies the role:

```go
// Before
if message.Role == anthropic.MessageParamRoleUser {
	blocks = message.Content
}

// After
if message.OfUser != nil {
	blocks = message.OfUser.Content
}
```

To print a speaker label beside each entry, call `message.GetRole()`. It returns a pointer to the role as a `string`, and it returns `nil` when no field is set, so check before dereferencing.